**An assistant that remembers you could end up telling you what you want to hear. Did Anthropic check for problems like that before giving Claude's memory to Pro and Max users?**

Anthropic says it did. Before expanding Claude's memory feature to Pro and Max plans in October 2025, the company ran what it called "extensive safety testing" across sensitive wellbeing-related topics and edge cases. The questions included whether memory could reinforce harmful patterns in conversations, lead to over-accommodation, or enable attempts to bypass Anthropic's safeguards. According to Anthropic, the testing identified areas where Claude's responses needed refinement, and the company then made targeted adjustments to how memory functions.